**Strange one. Since our MDM team rolled out a small profile for Claude Desktop, shell commands in my Code sessions can't reach any server at all. I never changed a setting. What happened?**

The profile turned on Claude Code's sandbox. In Claude Desktop, this happens when two conditions are both true: the profile or policy leaves your local configuration in place, and you left **Allowed egress hosts** at **Not set**. Under those conditions, the sandbox turns on in Code sessions wherever it can run, and shell commands reach no host.

The profile doesn't have to mention networking to cause this. One that sets only app-behavior keys, such as an update policy, is enough. Listing the hosts you need under **Capabilities > Allowed egress hosts** in the in-app configuration window resolves it.